`type` and `mcp_server_name` are the only fields an `mcp_toolset` must have, and both are strings. The first has to be the literal value `mcp_toolset`. The second names the remote Model Context Protocol (MCP) server, as defined in `mcp_servers`, that the toolset configures for the Claude Messages API's beta MCP connector.

```json
{
  "type": "mcp_toolset",
  "mcp_server_name": "google-calendar-mcp"
}
```

All remaining fields are optional. Since the `enabled` option defaults to `true`, this two-field object turns on every tool that `google-calendar-mcp` provides.